**We added an "ask Claude anything" panel next to our fixed recap. Does it inherit the recap's non-promptable status?**

It doesn't. Classification on Claude Platform is done for each offering in a product separately. The fixed recap is non-promptable because you write its instructions and people just receive a summary. The open chat lets end customers (your own customers) type their own requests and get open-ended output from Claude, so it's promptable even though the recap beside it isn't.

If you offer Enterprise Frontier Safeguards (EFS), each end customer of that chat has to be eligible when you first serve them with EFS. Adding a chat box is also a change that calls for classifying again before you make it.